**`requires_action` and `end_turn` with async tools**

In Claude Managed Agents with async tools (beta), `requires_action` means that a thread went idle because a call waits on the developer and nothing else can continue without an answer. The `stop_reason.event_ids` array names every call that waits at that moment. `end_turn` means that the agent waits with no script open and nothing left to read, or that you interrupted it.